Each job at an audiobook production house turns a long novel into one continuous narration script, often around 250,000 tokens, and the editors want it produced in a single turn. The jobs run as batch requests on Claude Opus 4.7. The rest of the company is adopting Claude Opus 5.6, so should this pipeline follow?

It should remain on Claude Opus 4.7. There, the `output-300k-2026-03-24` beta header lifts the batch `max_tokens` cap to 300,000. Claude Opus 5.6 returns an error for a batch request with `max_tokens` above 128,000, with or without that header.

The same advice covers batch workloads on Claude Opus 5.5, 5, 4.8 and 4.6, and on Claude Sonnet 5.5 and 5, where the header also raises the cap to 300,000. Any of them that needs more than 128,000 output tokens in one turn stays on the model it uses today.